**Our admin screen for @Claude has me lost between scopes, profiles and presets. Is there anything in the claude-tag-troubleshoot plugin that explains how these fit together?**

Use the `config-guide` skill. Within the claude-tag-troubleshoot plugin for Claude Code, `config-guide` is the reference for configuring @Claude, the agent you reach by tagging `@Claude` in a connected chat surface. It covers agents, agent scopes, identity profiles, presets, connections, rules, GitHub repos and custom instructions. The skill also contains the inheritance table, which relates to how settings pass from organization to workspace to channel, and a set of best practices.